**Q: Does Anthropic's legal plugin set have anything for drafting board approvals that get signed without a meeting?**

Yes. The corporate-legal plugin (also called the Corporate Counsel plugin) in Anthropic's GitHub repository anthropics/claude-for-legal includes a skill named `/written-consent`. It drafts a unanimous written consent of the board or of a committee in the company's house format, and it searches a consents repository for precedent to work from. The skill handles consents with multiple resolutions, flags director conflicts, covers state-law notice requirements and tracks signatories. It also carries a built-in scope warning for major one-off actions. As with every output of the plugin, the result is a draft for attorney review, not a legal conclusion.